`tail_kept` (kind `blocks_removed`) is a preserved-thinking prefix break on the Claude API where older turns are removed while the first message and newest turns stay verbatim. It comes from keep-first truncation or keep-tail compaction, where a Python harness combines its own `summarize(messages[:-k])` with `messages[-k:]`. The retained turns' `thinking` blocks verify only behind an on-demand compaction block under the `compact-2026-09-04` beta. Otherwise, send `drop_block` from the compaction onward or strip that thinking as a recorded decision, never in the middle of a tool round.